Explaining a research program to Claude over and over, keeping up with new papers, and judging whether a new model helps with one's own work each have a matching project. A workspace holds Claude's knowledge of the research, an agent locates new papers in the field and reports weekly, and a benchmark of five tasks tests new models. Learners make all three in the Claude Academy beta course AI Fluency for Scientists.